A project scientist has been handed interface scores before without any way to tell whether they were good. She wants her next binder campaign to start with a yardstick. The design brief of Binder Gauntlet, Anthropic's Claude Code skill for de novo miniprotein binders, builds one in. This prompt takes about an hour of session time on one local GPU.

It first asks Claude to choose a binding site and say why a binder there would be useful. Next comes the reference panel of known binders and non-binders:

```
2. Run the reference panel in controls/ through exactly the screen you will use for candidates,
   first, and write the numbers to controls/reference-points.md, so every later number has
   something to be read against.
```

The guide says to use its prompts unchanged on the first run. On later runs she changes the target lines, the constraints and the budget, and keeps the structure.